# Decision guide: where a failure shows up in a Managed Agents session on Amazon Bedrock

Problems in a beta Managed Agents session on Amazon Bedrock surface in different events from `GET /anthropic/v1/sessions/{session_id}/events`. Start from what went wrong.

**Did session execution hit a problem?** Look for `session.error`. Its `error` field takes one of 14 variants, among them:

| Variant | Meaning |
|---|---|
| `BetaManagedAgentsModelOverloadedErrorObject` | The model is overloaded; emitted once automatic retries are exhausted. |
| `BetaManagedAgentsModelRateLimitedErrorObject` | The model request was rate-limited. |
| `BetaManagedAgentsModelRequestFailedErrorObject` | A model request failed for a reason other than overload or rate-limiting. |
| `BetaManagedAgentsMCPConnectionFailedErrorObject` | An MCP server could not be connected to. |
| `BetaManagedAgentsMCPAuthenticationFailedErrorObject` | Authenticating to an MCP server failed. |
| `BetaManagedAgentsToolUseLimitReachedErrorObject` | The turn stopped at a limit on tool use. |

**Is the error code unfamiliar?** Fall back to `retry_status` and `message`, which are enough to match on when a client meets a new code. `BetaManagedAgentsUnknownErrorObject` is the fallback variant for unknown or unexpected errors.

**Did one MCP tool execution return an error?** Read `is_error` on the `agent.mcp_tool_result`, inspect its `content` (text, image, document or search result blocks), and follow `mcp_tool_use_id` back to the `agent.mcp_tool_use` event.

**Was a built-in tool call interrupted or denied?** Check `agent.tool_result`, which reports calls that the service ran or ended on its own, memory tool calls included. It offers `content` and `is_error`, and `tool_use_id` identifies the `agent.tool_use` event. Calls that went to the sandbox normally report through `user.tool_result`, so check that type too.